The `file` event in Inference hooks for Claude Enterprise belongs to file checks, which are in beta and cover only some uploads on claude.ai. In organizations with **Check files** on, it fires for a covered file before that file is stored. An upload refused by the check is not stored. The file frame, the data the organization's AI security server receives about the file, holds its metadata and sensitivity labels. The whole file is included only if an Owner turns on **Send file content**.